A theater chain's showtime-blurb service uses an official Anthropic client SDK, so its developer has never written a header by hand. This week the administrator issued him a Developer API key scoped to the organization, and he assumes that swapping in the key is the only change.

One more step is needed. With a Developer API key scoped to the organization, a Claude API request requires the `anthropic-workspace-id` header. Its value is the ID of the workspace that the request runs in:

```http
anthropic-workspace-id: wrkspc_01AbCdEfGhJkLmNpQrStUvWx
```

The client SDK takes care of the authentication, `anthropic-version` and `content-type` headers, but this one it leaves to the developer. He has to pass `anthropic-workspace-id` himself, using the ID of the workspace where the blurb service should run. Direct HTTP requests made with an organization-scoped Developer API key need the header as well.